Standing directives carry a recurring charge. Such a directive, once added to a Claude prompt, rides on every request, so its tokens are paid for each time. The edit is worthwhile on cost only if it nets positive against its own token mass, meaning that the saving exceeds what those tokens cost. The charge should be computed at the real cache-adjusted price, which accounts for how cached input is billed.